**Keeping tool calls in the current conversation**

After a few turns of discussion, a coding assistant is ready to let the SDK's beta tool runner take over, and it should stay on the message thread in use (Claude API beta, header `message-threads-2026-08-12`). Ask the thread helper for the runner. Go and C# pass the tools in, with `thread.NewToolRunner(tools)` and `thread.ToolRunner(tools)`. The other SDKs need no argument: `$thread->toolRunner()` in PHP, `thread.toolRunner()` in Java and TypeScript, `thread.tool_runner` in Ruby and `thread.tool_runner()` in Python.